**Should my parser throw on an organization type it hasn't seen?**

*I like strict validation. I map `claude_enterprise`, `claude_team` and `claude_platform` from the Compliance API's List organizations response and raise an error on anything else. Safe?*

No, that will break in two cases. First, `organization_type` is `null` for any organization outside those three kinds, such as a claude.ai organization on another plan. Second, Anthropic can add values, so a string you don't recognize should take the same code path as `null` instead of raising.

The three known values mean the following:

| Value | Organization |
| --- | --- |
| `claude_platform` | Claude Console organization |
| `claude_enterprise` | claude.ai organization on the Enterprise plan |
| `claude_team` | claude.ai organization on the Team plan |

Checking for `claude_platform` is how you pick out Console organizations.